**Storyline first (QuickDesign narrative-arc reference)**

The narrative-arc reference of the QuickDesign skill, kept in the anthropics/claude-plugins-community repository on GitHub, opens its instructions for multi-segment videos with a step called "Storyline first." A multi-segment video is one assembled from several separately generated clips, and a beat is the single story moment that a clip delivers. Before drafting any prompts, Claude is to write a one-line beat for each segment. The reference gives this sample: "Seg 1: pointing at the panda. Seg 2: hand drops, turns to camera. Seg 3: smiles, slight wave."